To reach a limited partner's ending capital for a period, take beginning capital, which is the ending figure on the prior statement, and add contributions, meaning capital calls paid this period. Subtract distributions, counting both cash and in-kind. Add the allocated net income or loss. Finally, subtract the carried interest allocation, but only if it crystallized this period. Claude rebuilds an LP's capital account in this way under the `nav-tieout` skill, which Anthropic ships in the statement-auditor agent plugin of its anthropics/financial-services repository.